Rowan, Rocket Money's financial agent built on Claude, is designed so that failures can be traced to their exact origin. Aaron Dignan, VP of Product & AI, said, "We can trace the thread back to exactly where it went wrong—a specific classifier or a specific call—and fix it for everyone." A single fix therefore covers every user.